The earnings-analysis skill's workflow (anthropics/financial-services) says the latest earnings release can be found on a company's investor relations site, at `investor.[company].com` or `[company].com/investors`. Claude is told to open "Press Releases," "News" or "Earnings" and sort by date to find the most recent release. If that site is unclear, the workflow offers alternatives: a web search, or looking up the company on SEC EDGAR and checking the most recent 10-Q or 10-K filing date.